**The "stay quiet unless tagged" prompt for Claude Tag**

```text
@Claude stay quiet in this channel unless tagged.
```

This Claude Tag prompt asks Claude to hold back in a Slack channel except when someone tags it. The wording describes standing channel behavior, meaning an ongoing rule for the channel and not a request about one exchange. For that reason Claude applies it beyond the conversation in which it was sent. It is one of the prompts that shape behavior for every thread in a channel.